A career coach who works alone would like to publish an audio show every day, but the production work looks like more than one person can carry. He looks for an example of someone who manages it.

Pat Miller is the example Anthropic cites. He runs Small Business Owners Community, a nationwide group for solopreneurs, along with a daily podcast. Miller says the podcast could not exist without Claude Cowork handling production. He now teaches Claude to other solo founders as well. Lina Ochman, Anthropic's Head of U.S. SMB, described him in her September 10, 2026 article about the Claude SMB Tour, as an instance of people who teach other small businesses. She noted there that roughly one in five tour attendees was already a consultant or educator doing that kind of teaching.